The social-content-engine skill in Anthropic's Small Business plugin tells Claude to open the existing calendar first on every run and show three things before proposing anything new: posts published since the last run, posts still scheduled, and where the gap with nothing drafted starts. Its example looks like this:

```
Published since last run:   6 posts (Jun 2 – Jun 24)
Still scheduled:            4 posts (through Jul 6)
Gap starting:               Jul 7 — nothing drafted
```

In the skill's own words, "Owners judge this skill on whether the gap is shrinking."